**What's this `replayed` boolean on my deltas?**

*Never seen it before. I'm new to streaming from the Claude API, and our app has Resumable Messages on.*

It belongs to the Resumable Messages beta and appears on `content_block_delta` events. A value of `true` marks output that the paused response already returned, and `false` marks new output. For example, if the paused stream ended on the text "An ind", the resumed stream repeats it with the flag set:

```sse
event: content_block_delta
data: {"type": "content_block_delta", "index": 0, "replayed": true, "delta": {"type": "text_delta", "text": "An ind"}}
```

The flag keeps your interface from printing the same words twice. Skip a replayed delta in the display if you already showed that output. The skip applies to the display only, and you still build the block from every delta.